**Budgeting storage on a single small server**

A surveying firm processes drone photos with an agent on one modest machine under Docker Compose. Each job leaves several gigabytes in its working folder. Ahead of upgrading self-hosted Claude Managed Agents from 0.16.0, the owner asks how much free disk the new release will want.

After an upgrade from 0.16.0 or earlier, each session's `/workspace` usually stays for 7 idle days, so about a week of finished jobs can sit on disk at once. The firm can either leave room for that or shorten the period with `CMA_SANDBOX_WORKSPACE_KEEP` in the `.env` file:

```
CMA_SANDBOX_WORKSPACE_KEEP=3d
```

A value such as `3d` cuts the wait to three days. Choose one that still gives staff time to collect their output files.